**I lead an engineering team and keep going back and forth on how far to trust AI tools with real decisions. From the title, I figured the Shopify Black Friday webinar was only about infrastructure and traffic. Am I wrong?**

You are, because two of the four listed topics of "Engineers, agents, and Black Friday: what Shopify learned at peak" deal with that question of trust. The first is how to test an AI tool against a team's past decisions before trusting it with new ones. The second is where agents earned their place in peak preparation, and where a person still has to make the call. Farhan Thawar, VP and Head of Engineering at Shopify, is the speaker at the December 3, 2026 webinar. His views are his own and don't represent Anthropic.